"Not eligible yet" has two meanings in Anthropic's Verification Portal for an Enterprise Frontier Safeguards (EFS, in beta) application. As a message at submission, shown in place of **In review**, it says that the organization isn't eligible yet. In that case the portal didn't send the application, and no decision will come. As the decision status **Not eligible yet**, it means that Anthropic didn't approve the application, or that an approval has ended.